List Session Thread Events, the beta Claude API endpoint for listing the events of a Managed Agents thread, accepts three headers that are each marked optional. `anthropic-version` takes a string. `anthropic-beta` takes an array of AnthropicBeta values. `anthropic-workspace-id` takes a string. They accompany a request to `GET /v1/sessions/{session_id}/threads/{thread_id}/events`.